**Detecting that a stream ended on a tool call**

*I read `stop_reason` from the first event of my Claude Messages API stream and it's always null. Where do I learn that Claude wants a tool run?*

Look near the end of the stream. The opening `message_start` event has `stop_reason` set to `null`. When the response finishes with a tool call, the `message_delta` event reports `"stop_reason": "tool_use"` together with `usage.output_tokens`, and `message_stop` follows it:

```sse
event: message_delta
data: {"type":"message_delta","delta":{"stop_reason":"tool_use","stop_sequence":null},"usage":{"output_tokens":89}}

event: message_stop
data: {"type":"message_stop"}
```

The stop reason sits inside `delta`, while `usage` is alongside it. Run tool calls only when the stop reason is `tool_use`, so wait for this event before executing anything.